"Why should anyone run this trial?" A cardiologist planning his first multi-site study knows the answer in his head but can't get it onto the page in a sensible order.

The clinical-trial-protocol skill in Anthropic's healthcare plugin (repository anthropics/healthcare) sets that order. When Claude writes the Study Rationale, which is Section 2.1 of the protocol's Introduction, the skill asks for 2-4 paragraphs totalling about 50 lines. They address four topics in sequence:

1. Clinical Problem (15 lines)
2. Evidence Gap (15 lines)
3. Why This Study Now (15 lines)
4. Study Impact (10 lines)

The argument therefore moves from the condition and its current treatment, to what remains unknown, to why the timing is right, to what the results will change. The cardiologist gets a preliminary draft in that shape, which still requires professional consultation.